Teachers in a school district sign in to their work tools with Google accounts, and the district's administrator has registered an OAuth client so that the Claude app's Vertex AI connection can use Google sign-in too. He needs to know where the client's details go.

Claude Desktop on 3P (third-party) configures Google OAuth for Vertex AI with four managed-configuration keys:

- `inferenceVertexOAuthClientId` (Google OAuth client ID)
- `inferenceVertexOAuthClientSecret` (Google OAuth client secret)
- `inferenceVertexOAuthScopes` (Google OAuth scopes)
- `inferenceVertexOAuthLoginHint` (Google OAuth login hint)

Each name spells "OAuth" with a capital O and a capital A. All four are Connection keys and also work with the Admin Console, including the client secret. Unless a label in a key's entry says otherwise, they can also come from an MDM (mobile device management) profile, the local configuration file or a bootstrap server.